Alerts in PagerDuty are the raw trigger events grouped under an incident. The pagerduty-api skill in Anthropic's claude-tag-plugins repository lists them with `GET /incidents/{id}/alerts`, whose parameters are `statuses[]` (`triggered` or `resolved`), `alert_key` and `sort_by`. Each alert's `body.details` and `body.cef_details` carry the payload from the monitoring system that originated it. A `PUT` to `/incidents/{id}/alerts/{alert_id}` resolves an alert or re-associates it with a different incident.

```
GET /incidents/{id}/alerts?statuses[]=triggered
```